**Inputs to the hill-climbing report builder**

The report builder (`build-report.mjs`, or `build-report-lite.mjs` when the full viewer is not on disk) generates the HTML report for the claude-api skill's `/claude-api hillclimb` workflow. Its inputs are `summary.json`, `results.jsonl`, `traces/` and the `change.*` files. Each round of the eval loop already writes all of these, so building the report calls for no additional artifact. Running the script on `.claude/hillclimb/<flow>/` is enough.